Working infrastructure, repositories that hold automation, and documentation for using and maintaining them: in the Model Context Protocol (MCP) project, these three outputs are what one group is chartered to deliver. The documentation serves both the people who use the systems and those who keep them running. The group responsible is the MCP Infrastructure Working Group, which aims to make routine administration self-service for maintainers and contributors.